# Design note: adding desktop automation to a data entry product

**Goal.** Customers want Claude to copy figures from a desktop spreadsheet application into a desktop inventory program.

**Tool choice.** We considered the browser use tool, which is the better match when a task never leaves webpages, since its tools work on the page itself and need no full desktop. Both of our programs are desktop applications, so we chose the computer use tool.

**Hosting.** Claude Managed Agents is ruled out because the computer use tool isn't currently offered there. The tool is client-side: our application runs each call in an environment under our control. Screenshots and files are captured and kept in that environment, not by Anthropic. The tool is also eligible for zero data retention (ZDR), with restrictions for Covered Models.

**Platform.** We call the Claude API today, where computer use is stable. It is also stable on Microsoft Foundry, Claude Platform on AWS, Amazon Bedrock (bedrock-runtime included), and both the Anthropic managed and Google managed forms of Claude Models on Google Cloud.

**Model and version.** Our service runs Claude Sonnet 4.6. That model supports computer use only through the `computer_20251124` tool version, as do Claude Opus 4.7, Claude Opus 4.6, and Claude Opus 4.5. The version requires a beta header. Two headers exist for earlier tool versions, `computer-use-2025-11-24` and `computer-use-2025-01-24`. Adopting the newer `computer_toolset_20260801` would mean changing models.

**Rollout.** The feature stays off for each customer until we have explained the relevant risks and the end user has consented.